One typo fix in a tool description breaks a patent-search notebook running on Claude Fable 5.2. New conversations work, but every resumed one returns a 400.

The cause is the edit itself. Changing a tool's entry in `tools[]` during a conversation restarts the prompt cache and invalidates the thinking blocks produced earlier. Sending those blocks back is rejected with a 400 on every account on Claude Opus 5.6, Claude Sonnet 5.6, Claude Fable 5.2 and Claude Mythos 5.2, and possibly on other models that run the same check.

The fix is to leave `tools[]` as first sent for the life of each conversation. Corrected text can go out in new conversations. Alternatively, under the `inline-tools-2026-09-15` beta (Claude API, Claude Platform on AWS, Claude Models on Google Cloud (Anthropic managed), Microsoft Foundry), a `tool_addition` block carrying `{"type": "tool_definition", "definition": {...}}` replaces the definition from that point on.